**My test asserts that the created session object contains the message I seeded. It fails. Was my message dropped?**

The message was saved, and the assertion is looking in the wrong place. Claude Managed Agents doesn't echo `initial_events`, the events supplied when a session is created, on the create response. List the session's events to see them, each with its server-assigned ID. In Python:

```python
session = client.beta.sessions.create(
    agent=AGENT_ID,
    environment_id=ENVIRONMENT_ID,
    initial_events=[
        {"type": "user.message", "content": [{"type": "text", "text": "Review the auth module."}]},
    ],
)
events = client.beta.sessions.events.list(session.id)
```

Seeded events are persisted before the create call returns, so point the test at the listed events instead of the session object.